Reading through an older repository, Priya notices that its chat loop with Claude has no async generator anywhere. Her own newer project needs one to feed messages in over several turns, and she wonders what the old code was using.

It used the V2 session API of the TypeScript Agent SDK. V2 was an experimental interface that removed the need for async generators and for yield coordination, meaning the work of deciding when a generator hands over its next message. Rather than managing generator state across turns, the code ran each turn as its own cycle: one `send()` call followed by one pass over `stream()`.

Priya cannot copy the pattern into a project on TypeScript Agent SDK 0.3.142, because that version removed V2. The interface is no longer supported, 0.2.x was the last version to include it, and `query()` replaces it.